**Contentful MCP: can I stop the AI from changing content and only let it look things up?**

Yes, through the Granular Tool Control feature of the Contentful Remote MCP App, the app described in the Contentful MCP listing in the Claude marketplace. Individual tools can be toggled on or off one at a time. That lets you restrict AI clients to read-only content queries, which is what you are after. The same toggles work in the other direction: write operations can be enabled for agentic content pipelines, where an agent needs to modify content and not just read it.